An application that needs a photo described, two pictures compared, or the items in an image counted can send those images to Claude directly as part of a message. More involved visual analysis tasks work the same way: the image travels in the message along with the request. The feature that makes this possible is Claude's vision capability, which the Claude Academy course on Claude with Google Cloud's Vertex AI covers under image support.